A sandboxed command in Claude Code can see the real value of an environment variable that user settings had masked, if user settings were left out of the session. Variable masks from that source are dropped, although its `deny` entries remain in force and its file masks turn into blocks on reading. Leaving out project or local settings goes further, since every `sandbox.credentials` entry from the excluded source stops applying. The flag that excludes a settings source, and so causes these effects, is `--setting-sources`.